**Where a custom style's settings go**

To give a custom Claude Code output style (a Markdown file of instructions for Claude's role, tone, and format) its own display name, a summary, or a choice about coding instructions, put YAML at the very top of the file, opened and closed by `---` lines. Any subset of the settings works, because every one is optional. They are spelled as lowercase, hyphen-separated words: `name`, `description`, `keep-coding-instructions`, and `force-for-plugin`, the last being for plugin styles only. This block is the style's frontmatter.

```markdown
---
name: Diagrams first
keep-coding-instructions: true
---
```